Imagine a sandbox shell that has an API key in `ANTHROPIC_API_KEY` and also one customer's OAuth access token from Linked billing, a feature of the Claude Platform OAuth beta. An agent runs a command there, expecting it to be able to bill only that customer. What goes to the Claude API is the key, which authenticates the request and doesn't carry the token's one-customer limit. The command-line client that makes this substitution is the `ant` CLI.